**Migration checklist: turning a blocking test tool into an async tool on the Claude Messages API**

A coding agent holds back its reply to Claude for minutes while a test suite runs. With async tools, it can reply at once and send the outcome later. Confirm first that the model is Claude Opus 4.8 or newer, since an older model returns a 400 error for the wait tool or a running result. The tool loop must be your own, because the SDK's tool runner doesn't support async tools. No beta header is required.

**Leave alone: the tool definition.** There is no async setting to add, and this custom tool stays as it is:

```json
{
  "name": "run_tests",
  "description": "Run the test suite of one package. A run takes minutes.",
  "input_schema": { "type": "object", "properties": { "package": { "type": "string" } }, "required": ["package"] }
}
```

**Add: the wait tool.** It goes into the same `tools` array, and Claude calls it when nothing is left to do or say until a result arrives.

```json
{ "type": "wait_20261101", "name": "wait" }
```

**Change: the first reply.** In the `user` message that follows the call, send a running result, which is a `tool_result` that leaves the call open:

```json
{ "type": "tool_result", "tool_use_id": "toolu_01", "content": "Started job 12. The tests are still running.", "status": "running" }
```

**Keep: the full history.** Every request repeats the same `tools` and all of `messages`. In a run where Claude calls `wait`, the third request holds five messages: the user's task, the `run_tests` call, the running result, Claude's text with its `wait` call, and a `user` message with the wait result and the test outcome.